A travel agency's planning assistant has a custom `check_group_fares` tool that takes several minutes. The developer also wants Claude to use a tool that the API runs itself and a remote service reached through the MCP connector, and she wonders whether all three can share one request.

On the Claude Messages API, they can. Async tools let her application answer the slow custom call at once with a `tool_result` whose `status` is `"running"`, then send the real result later. Server tools, the MCP connector and programmatic tool calling are supported beside async tools, with limits. Their own calls can't be async, so only Claude's direct calls to `check_group_fares` can get a running result. The combination also has rules about what to send next, which depend on the response's `stop_reason` and on whether any of those calls is unfinished. Async tools need no beta header of their own.